**Removing `bash` from a Claude Managed Agents agent: which line does it?**

Add `{ "name": "bash", "enabled": false }` to the `configs` array of the agent's `agent_toolset_20260401` entry. That entry is the built-in agent toolset, and `configs` holds its per-tool settings. You send it at creation time, in the body of `POST https://api.anthropic.com/v1/agents` with the `anthropic-beta: managed-agents-2026-04-01` header:

```json
{
  "name": "Restricted Agent",
  "model": "claude-opus-5-6",
  "tools": [
    {
      "type": "agent_toolset_20260401",
      "default_config": { "enabled": true, "permission_policy": { "type": "auto" } },
      "configs": [
        { "name": "bash", "enabled": false },
        { "name": "web_fetch", "enabled": false },
        { "name": "web_search", "enabled": false }
      ]
    }
  ]
}
```

Only the first object concerns `bash`. The other two switch off the web tools, which are controlled separately.